**I assumed Anthropic's jailbreak bounty only ever tests what's already shipped. Do unreleased safeguards get tested too?**

Sometimes, yes. The main focus of Anthropic's Model Safety Bug Bounty Program on HackerOne is universal biological jailbreaks that beat the Constitutional Classifiers, and the free model alias given to participants reflects the model and classifiers live on Anthropic's latest, most advanced model. Beyond that, Anthropic occasionally runs targeted programs inside the overall Program. Their purpose is to check how robust classifiers are when Anthropic hopes to launch them in the future. These targeted programs happen only from time to time, whereas the overall Program is ongoing and accepts reports from admitted participants at any time.